Does the commentary on slide 4 still reconcile with the figure on slide 17, and has someone added a metric with no definition? Questions like these used to send Anthropic's Alice Fong back through the entire quarterly board deck after every update, since figures changed until the morning of release while partners edited their slides simultaneously. By her account, Claude now does that checking, which she calls the "integrity layer" underneath the work, so her own hours go to the narrative on top.